The rollercoaster forum example in the Claude Cookbook recipe "Building a moderation filter with Claude" (published March 3, 2024) ran five post titles through `claude-haiku-5-5`, with guidelines that block content unrelated to rollercoasters, theme parks or the amusement industry. ALLOW went to "Top 10 Wildest Inversions on Steel Coasters", "My Review of the New RMC Raptor Coaster at Cedar Point" and "Rumor: Is Six Flags Planning a Giga Coaster for 2025?". BLOCK went to "Best Places to Buy Cheap Hiking Gear" and "My Thoughts on the Latest Marvel Movie".